**How to see which command Claude Code rejected**

Use the `claude_code.tool_decision` OpenTelemetry event to investigate refused tool calls in Claude Code. The older `claude_code.safety_event` is no longer an option: v2.1.312 and later don't send it, and no setting brings it back.

1. Turn on telemetry, a logs exporter and tool details, then start Claude Code:

```bash
export CLAUDE_CODE_ENABLE_TELEMETRY=1
export OTEL_LOGS_EXPORTER=console
export OTEL_LOG_TOOL_DETAILS=1
claude
```

2. Filter for `tool_decision` events where `decision` is `"reject"`. Most Read, Write and Edit calls refused by a `Read` or `Edit` deny rule don't send this event.

3. Parse `tool_parameters`. It is a JSON string with the same shape as on the tool result event, without post-execution fields such as `git_commit_id`.

4. Read the fields for the tool in question:
   - Bash: `bash_command`, `full_command`, `timeout`, `description`, `dangerouslyDisableSandbox`. The desktop app's workspace bash tool also shows `tool_name` as `Bash` but gives only the first three.
   - MCP tools: `mcp_server_name`, `mcp_tool_name`.
   - Skill tool: `skill_name`.
   - Agent tool or legacy Task tool: `subagent_type`.

MCP calls need some care. For a user-configured server whose `tool_source` is `"mcp"`, `tool_name` is the literal string `"mcp_tool"`, so the real server and tool names come from `tool_parameters`. Servers that Claude Desktop provides in-process, reported as `"sdk_host_builtin_mcp"`, include `mcp_server_name` and `mcp_tool_name` even when `OTEL_LOG_TOOL_DETAILS` is off.

When comparing an accepted call with its `tool_result` event, expect possible differences: a permission decision can rewrite the tool input through `updatedInput`, and the two events may then show different values.